**How many tokens did one API key use in each service tier?**

Answering this for a Claude Console organization starts with two IDs, found in the Claude Console or through the List API Keys and List Workspaces endpoints. Filter on both, group by `service_tier`, and each tier gets a single row totaling the week. In the Python SDK, the method is `client.beta.organization.analytics.usage.list`, from the Usage and Cost Analytics API (beta).

```python
import anthropic

client = anthropic.Anthropic()

tiers = client.beta.organization.analytics.usage.list(
    starting_at="2026-09-01T00:00:00Z",
    ending_at="2026-09-08T00:00:00Z",
    workspace_ids=["wrkspc_01JwQvzr7rXLA5AGx3HKfFUJ"],
    api_key_ids=["apikey_01Rj2N8SVvo6BePZj99NhmiT"],
    group_by=["service_tier"],
)

for row in tiers:
    print(row.group.service_tier, row.usage.total_tokens)
```